**How to respond when a `claude remote-control` server can't renew its connection**

The Claude Code command `claude remote-control` runs a Remote Control server in a terminal. The server's connection has a credential that expires, and the server uses your claude.ai login to renew it. When the server can't use the login to renew the credential before expiry, that terminal shows a warning such as this one:

```text
Remote Control could not renew this computer's connection: claude.ai did not accept the sign-in it uses. Run `claude /login` to sign in again. The connection keeps working for about 26 hours; if it still cannot sign in then, it stops.
```

**Step 1: Read the last sentence.** It tells you how long the current credential still works, or that it has already expired. The 26 hours shown here belong to this example, so check the figure in your own warning.

**Step 2: Sign in from a second terminal.** If the warning tells you to run `claude /login`, open another terminal on the machine that runs the server and enter:

```bash
claude /login
```

Sign in with your claude.ai account.

**Step 3: Restart the server if it has stopped.** A server that still can't sign in once the credential has expired prints an error containing `Poll: Authentication failed (401)` and stops. Recovery then has two parts, in this order. First sign in again in the way the warning's second sentence describes. Then go back to the terminal where the server stopped and start it again:

```bash
claude remote-control
```